**Q: I'm wondering about timing. While Claude Code is still loading plugins, is there a window in which a user's plugin could write a pinned environment variable before sec-default is checking?**

The sec-default mod covers the load as well. From the first plugin's admission until the whole set serves, any operation a plugin makes is raised through the plugins admitted so far, with sec-default first in line. That includes an operation the plugin left running between the load's steps. As a result, a person's `plugin.register` hook that tries to write a pinned variable (one that sec-default keeps user-installed plugins from setting or unsetting) is refused during the load just as it would be at any later time.